While preparing next month's forecast, a project manager wants the upper bound on what the organization's Claude API usage is allowed to cost. That upper bound is the spend limit, one of the two kinds of limit attached to a usage tier. It can be viewed by opening the Claude Console and going to the Spend limits page at `https://platform.claude.com/spending/spend-limits`.